A startup engineer wants her plugin to reach the team's issue tracker, code host and chat workspace, and she needs the exact addresses and connection types to write down.

The `.mcp.json` file of the `engineering-workflow` example plugin, from the create-cowork-plugin skill in Anthropic's knowledge-work-plugins repository, declares the plugin's MCP servers, which integrate external services. Three servers sit under `mcpServers`, each with a `type` and a `url`:

```json
{
  "mcpServers": {
    "linear": {
      "type": "sse",
      "url": "https://mcp.linear.app/sse"
    },
    "github": {
      "type": "http",
      "url": "https://api.githubcopilot.com/mcp/"
    },
    "slack": {
      "type": "http",
      "url": "https://slack.mcp.claude.com/mcp"
    }
  }
}
```

The types are not all the same. The `linear` entry uses `sse`, while `github` and `slack` both use `http`. These three entries correspond to the included servers that the plugin's `CONNECTORS.md` lists for project tracking, source control and chat. The file sits at the root of the plugin folder.